**Q: I came across something called Firefox Control in the Claude marketplace. What is it, roughly?**

Firefox Control is a plugin listed in the Claude marketplace that controls Mozilla Firefox. The listing's one-line summary reads "Control Mozilla Firefox: tabs, history and web content (privacy aware)", which names the three areas it works with: the browser's tabs, its browsing history, and the content of web pages.

The phrase "privacy aware" is the listing's own description of the plugin. In the longer description, the listing says that each domain needs explicit user consent, given through browser-side permissions, before the plugin can access any webpage content. The marketplace page offers an "Add to Claude" link for the plugin.